**Q: Default OAuth scopes for the Google sign-in in Claude Desktop? Can I change them?**

In Claude Desktop on 3P (third-party inference), the default uses claude.api, or cloud-platform on Vertex AI, which is now called Google Cloud's Agent Platform. To override it, set `inferenceVertexOAuthScopes`, a string key available since version 1.2581.0, to a space-separated list of scopes.

The in-app configuration window shows the key as **Google OAuth scopes**, and leaving the field empty keeps the default. Before Claude Desktop 19.28495.1, the field name starts with **Vertex OAuth** instead. With Claude Models on Google Cloud, wider scopes have a side effect: the token stays on the local computer, so Code sessions over SSH don't use that sign-in.